**Salesforce Headless 360 server: four tools, one flow**

The Headless 360 server is a Salesforce connector that the owner adds as a custom connector with a per-org address. The connector notes in Anthropic's small-business plugin describe four tools used in one flow every time:

1. `discover` takes a goal in plain words and returns ranked operations.
2. `describe` shows the chosen operation's parameters.
3. `dispatch_readonly` runs any read, such as a count, a SOQL query or a search.
4. `dispatch` runs only a write the owner approved, enforcing the signed-in user's access.

Claude is told never to `dispatch` a read or an operation it did not `describe`. There is no delete.